**Can a non-programmer make a custom Skill in Claude?**

*I don't code. Can I still teach Claude how we write quarterly business reviews?*

Yes. The easiest route to a custom Skill, a reusable package that teaches Claude your workflow, is a conversation with Claude. You write no code and create no files by hand.

1. Start a new chat and describe it, for example: "I want to create a skill for writing quarterly business reviews."
2. Answer Claude's interview questions about what the skill should do, what good output looks like, and when you'd use it.
3. Upload reference materials if you have any: templates, style guides, brand assets, or examples.
4. Claude generates a file containing the structured skill. Use Save skill on that file to add it to your Skills list.